No usage cap, output limit or cache setting is needed to let an executor model consult a more capable advisor model in the Claude API. Those controls, `max_uses`, `max_tokens` and `caching`, are optional. A definition without them holds three things, namely the tool type, the tool name and the advisor's model ID:

```json
{"type": "advisor_20260301", "name": "advisor", "model": "claude-opus-5-6"}
```

That object declares the advisor tool, which is in beta. The `claude-opus-5-6` advisor carries a data retention requirement; `claude-opus-5-5` is the advisor to use where an organization doesn't meet it.